`user.interrupt` has two different effects during an advisor consultation in Claude Managed Agents (beta), depending on its scope. The advisor is a model that the primary thread consults mid-turn, and each consultation runs in its own thread. Sent with that advisor thread's `session_thread_id`, the interrupt abandons the consultation only, and the agent carries on after a generic notice. Sent at session level, it halts all threads including the primary one, and the advisor thread is terminated without any advice being delivered.